Marta runs a small recipe site and has added an assistant that files each recipe through a tool, a function her server exposes for Claude to call with JSON arguments. Her editors click "save" and then watch a spinner until the whole request finishes. Several of them click again, assuming that it froze.

The fit is to combine tool use with streaming in the Claude API. With streaming turned on, her application receives real-time updates while Claude generates the tool's arguments, which makes the editor feel more responsive. In Python, those updates arrive as chunks of type `"input_json"`, where `stream` is the streamed response:

```python
for chunk in stream:
    if chunk.type == "input_json":
        print(chunk.partial_json)
```

By default the API buffers and validates these chunks one top-level key-value pair at a time, so Marta should expect updates in bursts, not a perfectly steady flow.